An engineer turned founder, Dele, drafted a table comparing his invoicing app with two rivals. He grouped its rows by his own backend services, and a prospective buyer could not follow it.

The competitive-brief skill in Anthropic's product-management plugin builds a feature comparison matrix, a table rating products feature by feature, in three steps:

1. **Define capability areas.** Group features into functional categories that matter to buyers, using the categories buyers use when evaluating and not the company's internal architecture.
2. **List specific capabilities.** Under each area, write out the particular features or capabilities to compare.
3. **Rate each competitor.** Apply one consistent rating scale.

Dele's mistake was in the first step. His rows need regrouping under headings a buyer would recognize, after which he lists the features beneath each heading and scores every product on the same scale.